The same tagged price sheet was refused on Monday and accepted on Thursday, and a grocery wholesaler's developer can't find any change in her filter for Claude uploads. Her logs show `not_checked` for Thursday's upload, an answer she allows.

In Inference hooks for Claude Enterprise, `not_checked` in a file frame's `sensitivity_labels.type` means Anthropic didn't read the Microsoft Purview sensitivity labels, or the read didn't finish. Label reads are part of the file checks beta, and while Anthropic pauses them, files that can hold a label give this answer.

Her AI security server has two options. Allowing `not_checked` lets a labeled file through whenever a read is skipped or fails, as it does during a pause. Denying it blocks harmless files at times, because Anthropic can skip a read, and a read can be slow or fail.